**Storage and retention of added Claude Science app work**

Claude Science app work that members add to Claude is stored in the organization's Claude account, and anything they don't add remains where it was. Retention depends on the plan. Team organizations' added copies are kept under Anthropic's standard data retention practices. On Enterprise, added projects and the chats inside them follow the organization's data retention settings for projects, while other items such as artifacts, skills, and memories may be subject to different rules.